Reviewing a colleague's pull request, Devon notices that a new weather tool ends with `return "Sunny, 22C"`. The code lives in the shared tool library of Anthropic's agent-sdk-workshop, `02-breakouts/_shared/tool_library.py`, and Devon suspects a bare string is the wrong thing to hand back.

He is right. A Python function decorated with the Agent SDK's `@tool` in that library must return a dict of this shape:

```python
{"content": [{"type": "text", "text": "..."}]}
```

The `content` key holds a list, and the item in it has a `type` of `"text"` along with the text itself. The workshop supplies a helper, `_text_result`, that builds this structure, so nobody has to type the nesting by hand. Devon's review comment asks for one change to the final line:

```python
return _text_result("Sunny, 22C")
```